**Q: Cases in our Claude hillclimb finished with different numbers of good reps. What arithmetic does the builder use, so my extra results page agrees with `report.html`?**

It averages in two stages. Each case is first averaged over its status-ok reps (the repeated attempts that completed properly), and those case means are then averaged across cases. If case A scored 1, 1, 0 and case B has one ok rep scoring 0, the result is (0.667 + 0) / 2 = 0.333, while pooling all four attempts would give 0.5.

Read per-case scores from `trajectory/scores.tsv`, which the report builder writes. When neither `node` nor `bun` is available to run the builder, compute them the same way from `results.jsonl`.